**Our language isn't in Claude's benchmark table**

*We serve Polish and Vietnamese customers, and Anthropic's Global-MMLU scores for Claude show neither language. How do we find out whether the output is good enough?*

Measure it yourself. Decide what success means for your application, build evaluations against those criteria, and run them in Polish and in Vietnamese. The general evaluation methods you would use for any Claude application also work for measuring output quality in each language you support.

A missing row doesn't mean a missing language. The published scores cover 15 languages, English included, and Claude is capable in many others. Performance does vary by language and is particularly strong in widely spoken ones, so test every language that matters to your use case.